**Code review question: besides the outright errors, which quieter differences between Claude Haiku 4.5 and Claude Haiku 5.5 touch token accounting and stored conversations?**

Two behavior changes to check. First, tokenization: Claude Haiku 5.5 uses the newer tokenizer of Claude 4.7 and later models, so the same text counts as approximately 30 percent more tokens than on Claude Haiku 4.5, with the exact increase depending on content. Recount prompts and revisit `max_tokens` and cost estimates. Second, account binding: `thinking` blocks from Claude Haiku 5.5 work only in the account that produced them or in an account linked to it. That matters only if stored conversations are replayed through a different account, in which case each should go through the account that produced it. Also, earlier thinking blocks stay in context on Claude Haiku 5.5 and count as input tokens.